Is this invention or technical proposal actually new? Patsnap's Patsnap IP Plugin for Claude includes a skill built around that question. The features of the invention are set against the closest patents, the evidence that decides the matter is verified, and two findings are kept apart in the report: novelty and inventive step. The skill that does this is named ip-novelty-search.